If nobody in a Claude Platform organization can sign in to Claude Code through Console billing after a workspace cleanup, check which workspaces were archived. One automatically created workspace holds the members who have signed in to Claude Code with their Claude Console accounts. Sign-in through Console billing is disabled for the entire organization when that workspace, the Claude Code workspace, is archived.